**Decision guide: which phase of eval-audit-and-sweep to run**

The eval-audit-and-sweep skill, from Anthropic's anthropics/cwc-workshops repository, gives Claude a playbook in two independent phases for getting trustworthy cost-quality numbers out of an existing LLM eval. Phase 1 is an audit for common reliability issues. Phase 2 is a sweep, which runs the eval across models and parameter settings and produces a recommendation. A user may want either one or both, so Claude chooses from the wording of the request and then reads the matching reference file before acting.

**If the user doubts the eval itself.** Requests such as "is my eval any good" or "review my eval" lead to Phase 1. Claude reads `references/audit.md`, a health-check checklist organized around task design, harness design, metrics hygiene and grader design. The grader portion includes the biases of LLM judges, which are models used to score other models' output. The same file explains how to report findings in measured, non-dogmatic language.

**If the user wants a model or configuration.** Requests such as "which model should I use" or "what's the cheapest config that still passes" lead to Phase 2. Claude reads `references/sweep.md`, which covers choosing the grid of configurations, instrumenting metrics for each cell of that grid, plotting, and stating a one-sentence recommendation. Where a companion file exists for a specific harness, `references/sweep.md` links out to it.

**If the user asks for both, or the request could mean either.** Claude runs Phase 1 first. The skill gives its reason directly: "a sweep over a broken eval produces misleading numbers."